**Why are the money fields in `spend_summary` in quotes?**

*Q: I expected numeric JSON for amounts when fetching a spend limit increase request from the Claude API, and my strict parser is set up for numbers. Are those values really quoted?*

In Anthropic's example response for the Claude API's Get Spend Limit Increase Request endpoint, yes. The monetary values in the `spend_summary` object, which summarizes spend for the requester, are strings and not JSON numbers. An excerpt:

```json
{
  "amount": "50000",
  "currency": "USD",
  "period_to_date_spend": "12050.5"
}
```

The `amount` field is the string `"50000"`, and `period_to_date_spend` is the string `"12050.5"`, which includes a decimal part. The `currency` field is `"USD"`. To match this shape, have your parser accept both money fields as strings and convert them yourself before doing arithmetic.